The webinar "Claude Code in Financial Services: From Analyzing Data to Modernizing Legacy Systems" shares, according to Anthropic, proven best practices from major banks. Anthropic also says that this on-demand session on Claude Code gives actionable guidance toward two goals: achieving faster migrations and reducing the overhead of manual code review.